**Where the types live: a map of Anthropic SDK namespaces**

A first Claude API program touches only a few types, yet each SDK files them differently. This passage locates them for four languages.

*Java* splits client from data. `AnthropicOkHttpClient` is imported from `com.anthropic.client.okhttp`, and `com.anthropic.models.messages` provides `Message`, `MessageCreateParams` and `Model`.

*Rust* makes a similar split inside one `use` statement, with `Client` at the top level of the crate and the rest under `types::messages`:

```rust
use anthropic::{
    Client,
    types::messages::{MessageCreateParams, MessageParam, Model},
};
```

No block type appears in that list. After setting `.model(Model::ClaudeOpus5_6)` and `.max_tokens(1000)` on the builder and sending the request, the Rust program outputs the answer with `println!("{}", message.text());` and has no loop over content blocks.

*PHP* does import a block type, because its printing code tests each block of the response:

```php
require 'vendor/autoload.php';

use Anthropic\Client;
use Anthropic\Messages\Model;
use Anthropic\Messages\TextBlock;

// after $message has been created:
foreach ($message->content as $block) {
    if ($block instanceof TextBlock) {
        echo $block->text . PHP_EOL;
    }
}
```

`Model` and `TextBlock` are siblings there, both under `Anthropic\Messages`.

*Ruby* separates that pair, and writes the full path at the point of use. The Claude Opus 5.6 constant is `Anthropic::Model::CLAUDE_OPUS_5_6`, in the singular namespace. The class for text blocks is `Anthropic::Models::TextBlock`, in the plural one:

```ruby
message.content.each do |block|
  puts block.text if block.is_a?(Anthropic::Models::TextBlock)
end
```

A developer arriving from PHP should not expect Ruby's model constant and block class to share a prefix.